**`/telegram:access pair` and `/discord:access pair` in Claude Code**

These two commands complete pairing, the process by which the Telegram and Discord channel plugins for Claude Code (research preview) fill their sender allowlist, the list of people whose direct messages reach your session. First find your bot in Telegram or Discord and send it any message. The bot answers with a pairing code. Then run the matching command in your Claude Code session:

```
/telegram:access pair <code>
/discord:access pair <code>
```

Use the first for Telegram and the second for Discord. Your sender ID is then added to the allowlist.